**Q: As an admin I paused another developer's scheduled deployment during maintenance on our self-hosted Claude Managed Agents server. Now I can't turn it back on. Aren't admins allowed to do everything?**

Not with scheduled deployments. The permissions split this way on a self-hosted server:

| Action | Who can do it |
| --- | --- |
| Update, unpause, or run manually | Only the creator |
| Read, pause, or archive anyone's | An administrator |

Pausing was within your rights as an administrator, but unpausing is reserved for whoever created the deployment. Ask that developer to unpause it. The same applies if the deployment needs an edit or a manual run.